**Looking up a call's details and QoS in Zoom Phone**

Checking the QoS (quality of service) of a Zoom Phone call means sending GET to `/phone/metrics/call_logs/{callId}/qos`, the operation `getCallQoS`. Call details from the call log come from a neighboring path whose parameter uses an underscore rather than camel case:

```
GET /phone/metrics/call_logs/{call_id}
```

That request is `getCallLogMetricsDetails`. For the list of call logs itself, GET `/phone/metrics/call_logs` is the endpoint, named `listCallLogsMetrics`. All three are Dashboard operations in the Zoom Phone API.